A developer maintains a pull request reviewer built on Claude Opus 4.8 (`claude-opus-4-8`). He expected the model to reason through tricky concurrency changes, but no response ever contains a `thinking` content block. His Messages API requests carry only the model, a token limit, and the diff.

Thinking is off by default on this model. Claude Opus 4.8, Claude Opus 4.7 (`claude-opus-4-7`), Claude Opus 4.6 (`claude-opus-4-6`), and Claude Sonnet 4.6 (`claude-sonnet-4-6`) think only when the request sets the `thinking` parameter.

The available mode depends on the version. Claude Opus 4.8 and Opus 4.7 support only adaptive thinking, in which Claude determines when and how much to think. Claude Opus 4.6 and Sonnet 4.6 support either adaptive thinking or legacy manual extended thinking, which uses `type: "enabled"` with a `budget_tokens` target.

For his reviewer on Claude Opus 4.8, the fix is to add `thinking: {"type": "adaptive"}`.